**External key configs in the Claude API**

An external key config is the record through which an organization tells the Claude API about an encryption key held in its own key management service (KMS). The API describes it as a CMEK (customer-managed encryption key) config. One is created by sending `POST /v1/organizations/external_keys`, and the result belongs to the organization of whoever made the call.

Only one body parameter is mandatory: `provider_config`, which carries the identity of the KMS provider and the auth coordinates for reaching the key. Its `type` selects among three providers: `"aws"` for AWS KMS, `"gcp"` for Google Cloud KMS and `"azure"` for Azure Key Vault. The other body parameters, `display_name`, `geo` and `user_profile_id`, are optional, as is the `anthropic-version` header. The `geo` value is the data residency geo, which determines the region where the key is used, and `us` is the single supported value.

A successful call yields an `ExternalKey` object. Its `type` is `"external_key"`, and it contains `id`, `attachment`, `created_at`, `updated_at`, `display_name`, `geo`, `provider_config` and `user_profile_id`. The form of `id` depends on the platform. It is a tagged ID that begins with `ekey_`, or, on Claude Platform on AWS, the ARN of an AWS KMS key.

Scope matters for how the config is used afterwards. The config lives at the organization level, and Workspaces attach to it. From the moment any Workspace references it, the provider fields are effectively immutable, because data already encrypted under the config can be decrypted only with that config.